Looking for a request ID on a content block, or on the message that `finalMessage()` assembles from a stream, finds nothing in the Anthropic TypeScript SDK. Neither nested objects nor stream-built messages carry one. For most methods, including `client.messages.create()`, the ID sits on the outermost returned object as `_request_id`. With `client.messages.stream()`, it sits on the stream object, and it can be read in a `text` event handler or once the final message has been awaited:

```typescript
const finalMessage = await stream.finalMessage(); // has no _request_id
console.log(stream.request_id);
```